Bedtime stories appear a few words at a time in a children's reading app, thanks to a small decoder that unpacks Claude's reply while it is still arriving. The decoder was built for Amazon Bedrock's `bedrock-runtime` integration (InvokeModel and Converse). The developer wonders whether it survives a move to Claude Platform on AWS, the Anthropic-operated Claude API reached through AWS.

It needs replacing, because the streaming formats differ:

- Claude Platform on AWS: SSE (server-sent events), the same as the Claude API
- Bedrock `bedrock-mantle`: SSE
- Bedrock `bedrock-runtime`: AWS EventStream

The app's decoder reads AWS EventStream, so after the move it must consume SSE instead. The same migration also requires rewriting request and response shapes to the Messages API format. A team starting from `bedrock-mantle` would face no change of streaming format, since both sides use SSE.